Reviewing a teammate's Terraform change, Kenji sees a list of Anthropic API caps and asks how to tell which part of the API each one governs.

That information sits in `items.group` of the `anthropic_rate_limits` data source, from the Anthropic Terraform provider (public beta). A rate-limit group is what an entry's limits apply to, and `items.group` has one nested attribute per group type, each with an `id`. `batch` is the Message Batches API and `files` is the Files API. `model_group` is a family of models. `skills` is the Skills API, `token_count` is the Token Count API, and `web_search` is the Messages API web search tool.

To read a group's identifier, Kenji goes through the attribute for its type:

```hcl
data "anthropic_rate_limits" "skills" {
  group_type = "skills"
}

output "skills_group_ids" {
  value = [for item in data.anthropic_rate_limits.skills.items : item.group.skills.id]
}
```